An architect named Olu has an eight-page PDF of site drawings that weighs 35 MB. His habit with heavy files is to shrink them or take screenshots of each page before showing them to Claude. His firm runs Claude Desktop with its own model provider.

His file falls inside a case that Claude Code 2.1.359 (January 5, 2027) improved. For PDFs over 20 MB with up to 10 pages, Claude sees their pages at the first read and also gets their text. The change applied to Claude Desktop, including its chats, when used with an organization's own model provider or server.

Olu can give Claude the drawings as they are and ask about both the images and the written notes. A 40-page specification of the same size is outside this improvement, because it covered files of up to 10 pages.